**Reuse the refused request's credentials when redeeming fallback credit**

A retry that redeems a refusal's credit token should authenticate exactly as the refused request did. If it arrives from some other organization, Claude Platform's fallback credit beta (`fallback-credit-2026-07-01`) rejects it with a 400 `invalid_request_error`:

```text
fallback_credit_token: does not belong to this organization
```

Code that matches on this message needs to allow for a variant: Claude Models on Google Cloud (Google managed) and Amazon Bedrock finish it with `this account` in place of `this organization`. Switching back to the original credentials fixes both variants.